**Design note: look-alike list calls in the Anthropic Rust SDK**

Several `list` methods in the Anthropic Rust SDK (anthropic-sdk-rust) take params with the same name while calling different endpoints. Our reporting service therefore identifies each call by its full accessor chain and by the type it returns when awaited. Every call below is a `GET`.

*Users.* `client.organization().analytics().users().list(UserListParams)` reads `/v1/organizations/analytics/users` and returns `Page<AnalyticsUserActivity>`. The params name also appears on `client.organization().users().list`, which returns `Page<OrganizationUser>`. Activity reports use the analytics chain.

*Skills and plugins.* Under `client.organization().analytics()`, `skills().list(SkillListParams)` returns `Page<AnalyticsSkillActivity>` from `/v1/organizations/analytics/skills`, and `plugins().list(PluginListParams)` returns `Page<AnalyticsPluginActivity>` from `/v1/organizations/analytics/plugins`. By contrast, `client.skills().list` returns `Page<Skill>` and `client.organization().plugins().list` returns `Page<Plugin>`.

*Service accounts.* `client.organization().workspaces().service_accounts().list(ServiceAccountListParams)` covers one workspace, at `/v1/organizations/workspaces/{workspace_id}/service_accounts`, and returns `Page<ServiceAccountWorkspaceMember>`. Its companion `add(ServiceAccountAddParams)` sends `POST` to that path and returns `ServiceAccountWorkspaceMember`. The organization-level `client.organization().service_accounts().list` returns `Page<ServiceAccount>` instead.

*Remaining analytics feeds.* The service also reads four more lists from `client.organization().analytics()`. Connector activity arrives as `Page<AnalyticsConnectorActivity>` from `connectors().list(ConnectorListParams)` at `/v1/organizations/analytics/connectors`. Single-day summaries arrive as `Page<AnalyticsSingleDayActivitySummary>` from `summaries().list(SummaryListParams)` at `/v1/organizations/analytics/summaries`. Artifact activity arrives as `Page<AnalyticsArtifactActivity>` from `artifacts().list(ArtifactListParams)` at `/v1/organizations/analytics/artifacts`. Chat project activity arrives as `Page<AnalyticsProjectActivity>` from `apps().chat().projects().list(ProjectListParams)` at `/v1/organizations/analytics/apps/chat/projects`.